A developer advocate at Anthropic has finished a small hook for Claude Code and wants to share it publicly, but she isn't sure what to write when she proposes the change. The repository anthropics/claude-code-playground, a collection of Claude Code setups, skills and demos maintained by the Anthropic DevRel team, answers this with its pull request template at `.github/pull_request_template.md`. The template has three sections. Under Summary, she says in a sentence or two what the pull request adds or changes. Under Directory, she names the folder where the entry lives, following the example `claude-code/hooks/<name>/`. Under Pre-flight, she ticks a checklist of seven items, and the full version of that checklist is in `_template/PREFLIGHT.md`. The repository isn't accepting outside contributions yet, and pull requests from outside Anthropic may be closed without review.